**Two rows in a capacity spreadsheet that should match**

Priya sizes infrastructure for a firm that protects water-treatment control systems. Her spreadsheet has one row filled in for Claude Fable 5 and an empty row for Claude Mythos 5, and she has set aside a day to research the second model's limits and rates.

She can copy the first row. Claude Mythos 5, model ID `claude-mythos-5`, is the same model as Claude Fable 5 and shares its specifications and pricing: a 1M-token context window, 128K tokens of maximum output, and $10 input and $50 output per million tokens. The column worth adding is eligibility. Claude Mythos 5 is offered for defensive cybersecurity work, and only to organizations verified through Anthropic's verification programs, so her firm needs verification before it can use the model.